**Who made this project, and why is `user` sometimes null?**

*My code reads the creator's email from Claude Compliance API project records and crashed on one today because `user` was null.*

The `user` field in the response from `GET /v1/compliance/apps/projects/{project_id}` describes the project's creator, and it can be either an object or null. As an object it has `id`, the user's tagged ID, and `email_address`:

```json
"user": {
  "id": "user_01WxYzAbCdEfGhJkMnPqRsTu",
  "email_address": "jane.doe@example.com"
}
```

Two situations produce null. Either the creator's account has been deleted, or the creator is no longer a member of an organization that your key may read. Check for null before reading `email_address`.